A developer building an interactive fiction game in Java notices that players stare at a blank screen until the whole next scene arrives. She wants to handle the reply piece by piece as it comes in.

The Claude Java SDK does this with streaming. Calling `client.messages().createStreaming(params)` with a `MessageCreateParams` returns a `StreamResponse<RawMessageStreamEvent>`, an object that delivers the response as a sequence of events. The documented pattern opens it in a try-with-resources block and reads the events through `streamResponse.stream()`.

```java
MessageCreateParams params = MessageCreateParams.builder()
    .model("claude-opus-5-6")
    .maxTokens(64000L)
    .addUserMessage("Describe the cave the player just entered")
    .build();

try (StreamResponse<RawMessageStreamEvent> streamResponse = client.messages().createStreaming(params)) {
    streamResponse.stream()
        .flatMap(event -> event.contentBlockDelta().stream())
        .flatMap(deltaEvent -> deltaEvent.delta().text().stream())
        .forEach(textDelta -> System.out.print(textDelta.text()));
}
```

Here the game prints each fragment of scene text as its event arrives, and the same pipeline could pass the fragments to the game's display.